**Q: I've worked with tool use for a while and want to see precisely what definitions get sent to the model. Where do I find them in the computer-use-best-practices quickstart?**

Look in `computer_use/tools/`. The computer-use-best-practices quickstart in anthropics/claude-quickstarts defines its tools explicitly: every computer-use tool and every browser-use tool that the model sees is fully specified in that directory. For each one you can read the exact name, the description and the JSON schema that go into the API call. The README lists these explicitly defined tools first among the features of the demo, which is a macOS reference implementation written to be read and modified.